Building a slide deck in .pptx format and following a company's in-house workflow called for different kinds of Skill when the Agent Skills beta (`skills-2025-10-02`) launched on the Claude Platform on October 16, 2025. Workflows and domain expertise went into custom Skills, folders of instructions, scripts, and resources that a developer uploaded to the `/v1/skills` endpoints of the Skills API. PowerPoint files, along with Excel (.xlsx), Word (.docx), and PDF files, were covered by the prebuilt Anthropic-managed Skills. The code execution tool was required in both cases.